**Q: Since the Receipts plugin summarizes my Claude Code sessions, the model must be reading my code and conversations to write the report, correct?**

A: No. With the Receipts plugin, the only thing that reaches the model is a small summary with three ingredients: your name from `git config`, aggregate counts, and project names. No code is sent, and no conversation content is sent. The names of tools and MCP servers are also left out, which means the list of services you've connected never leaves your machine. The session transcripts themselves are read locally from disk, and the model sees only that summary.